**Validating `file.path` in a Hardware Buddy folder push**

`file.path` is the filename in the `file` command that the Claude desktop app sends while pushing a dropped folder to a Hardware Buddy device:

```
{"cmd":"file","path":"manifest.json","size":412}
```

A device that accepts folder push should validate this value before writing, because the desktop sends whatever filenames are in the dropped folder. It should reject `..` and absolute paths, unless its filesystem holds nothing the maker would mind being overwritten.